**Example: `claude -p` with `--bare`**

`claude -p` sends a prompt to Claude Code non-interactively, and adding `--bare` makes startup roughly 10× faster than the default search for local `CLAUDE.md` files, settings and MCPs. This invocation combines the two with `--output-format=stream-json` and `--verbose`:

```
claude -p "summarize this codebase" \
    --output-format=stream-json \
    --verbose \
    --bare
```

The quoted text is the prompt, and each backslash continues the command on the next line.